A furniture maker's design assistant on the Claude API has 40 tools. A few get used constantly, while most handle rare jobs such as veneer matching. The developer wants both a smaller context footprint and a lower bill, and assumes one feature must deliver both.

Two Claude Platform approaches deal with tool definitions, in different ways. Tool search keeps definitions out of the context window until Claude asks for them: tools are marked `defer_loading: true` and a tool search tool is added, at the cost of one extra turn per lookup. Prompt caching leaves the number of tokens in context unchanged and reduces what repeated definitions cost on subsequent requests.

They combine. The developer can defer the rarely used tools so fewer definitions load, then use prompt caching to amortize the cost of the definitions that remain.